Lena maintains the desktop program that a veterinary clinic uses at its front desk. She wants a menu whose headings fold open to show the items beneath them, and she needs to know which DevExpress class does this and which package holds it.

The Dx Winforms plugin, made by DevExpress for the Claude marketplace, includes a skill for this job: `devexpress-winforms-accordion`. DevExpress describes it as an expert skill for the DevExpress WinForms AccordionControl. The control's full name is `DevExpress.XtraBars.Navigation.AccordionControl`, and it comes in the `DevExpress.Win.Navigation` NuGet package. The skill covers creating accordion menus and populating them, which are the two steps that Lena has ahead of her. She gets the skill by adding the Dx Winforms plugin to Claude from its marketplace page.